**Q: How far back does Recent Activity go in a Common Room contact profile, and will Claude tell me if the person has gone quiet?**

Sixty days. In the profile template of the Common Room plugin's contact-research skill (found in `anthropics/knowledge-work-plugins`), Recent Activity covers the last 60 days as 3–5 bullets, each with a date. The skill tells Claude to lead with this activity and to flag it when the newest item is over 30 days old, so a contact whose latest action was five weeks ago gets called out. The activity shown is the contact's own, not your team's. The section is included only if Common Room returned activity for that person.